# Design note: an organization inventory tool on the Anthropic Python SDK

This note plans a tool that reads an organization's invites, service accounts and federation rules through the Anthropic Python SDK, with edits added later. `client` is the SDK client, and `**params` denotes keyword arguments.

**Header.** The report opens with the `OrganizationInfo` from `client.organization.retrieve()`. That method needs no ID, and it calls GET /v1/organizations/me.

**Listings.** Two page types appear, so type hints must allow for both.

| Call under `client.organization` | GET path | Returns |
|---|---|---|
| `invites.list(**params)` | /v1/organizations/invites | `SyncPage[OrganizationInvite]` |
| `service_accounts.list(**params)` | /v1/organizations/service_accounts | `SyncPageCursor[ServiceAccount]` |
| `federation.rules.list(**params)` | /v1/organizations/federation_rules | `SyncPageCursor[FederationRule]` |
| `federation.rules.workspaces.list(federation_rule_id, **params)` | /v1/organizations/federation_rules/{federation_rule_id}/workspaces | `SyncPageCursor[FederationRuleWorkspace]` |

The last call takes a rule ID, so the tool makes it for each rule.

**Detail views.** `invites.retrieve(invite_id)`, `service_accounts.retrieve(service_account_id)` and `federation.rules.retrieve(federation_rule_id)` each send a GET to the collection path plus the ID. They return `OrganizationInvite`, `ServiceAccount` and `FederationRule`.

**Edits in a later phase.** Service accounts and rules each have `create(**params)`, a POST to the collection path, and `update` with the ID first, a POST to the ID path; both return the resource's own type. A workspace joins a rule through `federation.rules.workspaces.add(federation_rule_id, **params)`, a POST to the rule's workspaces path that returns a `FederationRuleWorkspace`. Invites get no edit form, because no `update` is listed for them. The tool offers `invites.create(**params)` (POST /v1/organizations/invites, returning `OrganizationInvite`) and `invites.delete(invite_id)` (DELETE on the ID path, returning `InviteDeleteResponse`).